**Chat app here, so an answer matters more to us than a discount. What do we risk by letting retries through even when the refusal's credit token doesn't work?**

That behavior is the `best_effort` mode of fallback credit (beta) for Claude. If the token check fails, or redemption is unavailable, the retry is served anyway and billed at the normal price.

Two risks remain. First, some tokens require the retry to continue the refused response. If yours doesn't continue it, `best_effort` still serves the request, so server tools run again and you are billed for them again. Second, the mode doesn't remove every error. A continued response whose token fails gets a 400 error on models that reject prefill, and continuing a request that can't be continued gets a 400 error in any mode.